`BetaManagedAgentsUserMessageEventParams` represents a message from the user to a Claude Managed Agents (beta) session in the C# SDK. Its `Content` property is a list, and the words go in the `Text` of a `BetaManagedAgentsTextBlock`. Send it only once the session's event stream is open, because a stream opened afterward delivers only later events.

```csharp
var events = client.Beta.Sessions.Events;
using var stream = await events.WithRawResponse.StreamStreaming(session.ID);

BetaManagedAgentsEventParams prompt = new BetaManagedAgentsUserMessageEventParams
{
    Content = [new BetaManagedAgentsTextBlock { Text = "Write a script that counts words in a file" }],
};
await events.Send(session.ID, new() { Events = [prompt] });
```